**Q: What commands get my TypeScript MCP server onto npm so I can list it in the MCP Registry afterward?**

First confirm that `package.json` already has `mcpName`, the property the MCP Registry uses to verify that an npm package matches the server's metadata, for example `"mcpName": "io.github.my-username/weather"`. Then build and publish:

```bash
# Install dependencies
npm install

# Build the distribution files
npm run build

# If necessary, authenticate to npm
npm adduser

# Publish the package
npm publish --access public
```

`npm adduser` is needed only if you aren't already authenticated. This npm publish comes before the registry publish because the MCP Registry, currently in preview, hosts metadata for Model Context Protocol servers and not the artifacts. npm's guide at https://docs.npmjs.com/creating-and-publishing-scoped-public-packages covers the details.